Playing it safe, the developer of a coworking-space app marked every input of the room-search tool as mandatory: date and floor alike. Yet most members don't care about the floor, and the backend can search without one.

In a Claude API tool's `input_schema`, the `required` list should hold only the parameters that are truly required. The rest should be optional, with defaults. A room search cannot run without a date, so `date` stays in the list. `floor` comes out of it and falls back to all floors.

```json
{
  "name": "search_rooms",
  "description": "Call this when a member asks for an available meeting room",
  "input_schema": {
    "type": "object",
    "properties": {
      "date": {"type": "string", "description": "Day of the booking"},
      "floor": {"type": "string", "description": "Floor to search; defaults to all floors"}
    },
    "required": ["date"]
  }
}
```